It is late afternoon in Boston when a nurse finishing her shift learns that her brother is in town for one evening. She wants to take him to dinner tonight and has no time to call around asking who has a free table.

The Resy plugin, listed on the Claude marketplace for restaurant reservations across the United States, describes a short path for this. According to the listing, users share what they are looking for, and can then instantly browse top restaurants, check real-time availability and secure a table in seconds. She would say that she wants dinner for two tonight, look through the restaurants, see which have open tables and book one.

Real-time availability matters most to her, since she needs a table that is open tonight. Resy's listing names "a last-minute dinner" as one use and "a special night out" as another.